A market research agent works through long jobs with many tool results. Its developer depends on the platform to keep the conversation small, and notices one request in which that trimming seems to have paused.

The agent combines strict tool use on the Claude API (`strict: true`, which makes Claude's tool inputs follow a JSON Schema) with two context features: compaction at a token threshold and tool result clearing. A strict call might fail to match its schema or might name a client tool that isn't in the request. After such a call, compaction at a token threshold and tool result clearing might not run again until the next request.

The effect concerns the remainder of the request containing the mismatched call. The developer shouldn't assume either feature keeps running through the rest of that request, and should check for a mismatched call when diagnosing the pause.